Before calling a private Model Context Protocol (MCP) server from the Claude API, check that your model ID is among the following: `claude-haiku-4-5-20251001`, `claude-haiku-5-5`, `claude-sonnet-4-6`, `claude-sonnet-5`, `claude-sonnet-5-5`, `claude-sonnet-5-6`, `claude-opus-4-5-20251101`, `claude-opus-4-6`, `claude-opus-4-7`, `claude-opus-4-8`, `claude-opus-5`, `claude-opus-5-5`, `claude-opus-5-6`, `claude-mythos-preview`, `claude-mythos-5`, `claude-mythos-5-1`, `claude-mythos-5-2`, `claude-fable-5`, `claude-fable-5-1`, or `claude-fable-5-2`. This is the supported model list for MCP tunnels on Claude Platform, which are in research preview.